The mcp-builder skill, Anthropic's guide to creating MCP (Model Context Protocol) servers, recommends clear, descriptive tool names because they help agents find the right tools quickly. It asks for consistent prefixes and action-oriented naming, and gives two examples:

```
github_create_issue
github_list_repos
```

Both names share the `github_` prefix and follow it with an action, `create` or `list`, and the thing acted on.